**Tracing a message back to the delegation that caused it**

Kwame's code review agent hands parts of its job to helper agents. When he reads messages afterward, he can't tell which handoff produced which text, so he has been guessing from the wording.

The Python Agent SDK records the link on `SessionMessage`, the type that `get_session_messages()` returns. A subagent is a helper agent spawned through the `Agent` tool. For a subagent's message, `parent_tool_use_id` holds the id of the `Agent` tool-use block that spawned it, so messages that share the value came from the same delegation.

The property is `None` for main-session messages, and it is also `None` for older sessions. A `None` value therefore doesn't always mean that the main agent wrote the message.

```python
def origin(msg):
    if msg.parent_tool_use_id is None:
        return "main session or older session"
    return f"subagent spawned by {msg.parent_tool_use_id}"
```